Ruth, a network administrator at a furniture maker, is told that Anthropic's trace deliveries fail with a complaint about the address. The hostname resolves from her desk inside the office network, so she assumes that the message is wrong.

The message comes from `last_error`, the field describing the most recent failed delivery to a telemetry destination (an endpoint that receives traces). It is shown by the Anthropic Terraform provider's `anthropic_telemetry_destinations` data source. The text `invalid address` has two meanings: a hostname that doesn't exist, and an address that isn't publicly routable. Ruth has to check both the spelling of the hostname and whether its address is publicly routable.

Other example messages are `temporary DNS failure`, `TLS failure`, `timeout`, `connection failure`, `HTTP error (status 503)` and `redirect (status 301)`. These are examples rather than a complete list.